**Cross-origin iframes in the Zoom Cobrowse SDK**

The Zoom Cobrowse SDK doesn't work inside cross-origin iframes unless the SDK loader snippet is injected into each one. Same-origin iframes need no extra setup. The `zoom-cobrowse-sdk` skill of the partner-built Zoom plugin (anthropics/knowledge-work-plugins) gives this snippet, which defines the global `ZoomCobrowseSDK` and loads the script from `https://us01-zcb.zoom.us/static/resource/sdk/${ZOOM_SDK_KEY}/js`:

```html
<script>
const ZOOM_SDK_KEY = "YOUR_SDK_KEY_HERE";

(function(r,a,b,f,c,d){r[f]=r[f]||{init:function(){r.ZoomCobrowseSDKInitArgs=arguments}};
var fragment=a.createDocumentFragment();function loadJs(url) {c=a.createElement(b);d=a.getElementsByTagName(b)[0];c.async=false;c.src=url;fragment.appendChild(c);};
loadJs('https://us01-zcb.zoom.us/static/resource/sdk/${ZOOM_SDK_KEY}/js');d.parentNode.insertBefore(fragment,d);})(window,document,'script','ZoomCobrowseSDK');
</script>
```